Three requests land on a solutions architect's desk in one week. A museum wants stored oral-history recordings turned into text, an events team wants to take in a meeting's media while it is happening, and a research group wants a bot to join calls and record them. She needs to assign each one to the right Zoom product.

The Scribe skill in the Zoom plugin for Claude sets a guardrail that separates three products:

- `scribe` = file/storage transcription service
- `rtms` = live media stream ingestion
- Meeting SDK Linux = participant bot capture / raw recording

Under that guardrail, the museum's archive goes to `scribe`, the events team's live stream goes to `rtms`, and the research group's bot is built on Meeting SDK Linux. The skill keeps this line clear because related Zoom products can steer users away from the one they need.